To keep his eval alive, a developer at a fundraising platform has wrapped the parser in retries and regex cleanup. A Claude judge call grades donor letters, its prompt ends with "respond with only JSON", and parsing fails whenever the explanation quotes a phrase from the letter.

The cause is free-text JSON, which fails on unescaped quotes in the explanation often enough to matter in an eval.

The Claude API's structured outputs feature is the better tool for a judge call. The request sets `output_config.format` with a JSON schema describing the verdict, in this case a score and a short explanation, in place of the prose instruction. The schema makes the parse deterministic under one condition: the response's `stop_reason` is `end_turn`. His script should therefore check `stop_reason` before parsing and not assume a parseable verdict for any other value.